# Decision guide: should you set `MCP_PROTOCOL_NEGOTIATION` in Claude Code?

Claude Code v2.1.323 and later reaches MCP (Model Context Protocol) servers solely through its v2 client runtime, which rests on MCP TypeScript SDK 2.x and supports revision 2026-07-28 of the protocol. Outside compatibility mode, it asks HTTP, stdio, and claude.ai connector servers whether they support that revision, adopts it where they do, and uses the earlier handshake for the rest. The `MCP_PROTOCOL_NEGOTIATION` environment variable adjusts whether Claude Code asks.

| Situation | Setting |
| --- | --- |
| You upgraded a stdio server and it still connects on the earlier handshake | `auto` |
| You want Claude Code to stop asking servers about revision 2026-07-28 | `legacy` |
| Your session uses channels | Do not use `auto` |

**A possible reason an upgraded server stays on the earlier handshake.** While the variable is unset, Claude Code can skip the question for a stdio server for 7 days, for example after that server exits when asked.

```bash
MCP_PROTOCOL_NEGOTIATION=auto claude
```

**Why channels rule out `auto`.** A channel is an MCP server that pushes messages, such as Telegram messages, Discord chats, or webhook events, into your session. The `auto` value can stop those messages.

**Other reasons for the earlier handshake.** In compatibility mode, started with `MCP_SDK_GENERATION=v1`, every server uses the earlier handshake whatever value `MCP_PROTOCOL_NEGOTIATION` holds. Separately, Anthropic can use a feature flag fetched by Claude Code to keep one specific server on the earlier handshake or away from its notification stream.